# Worked example: one `get_alerts` call through the Rust MCP weather server

Suppose a Model Context Protocol (MCP) client calls the `get_alerts` tool of the Rust weather server (built on the `rmcp` crate) with the state `"ca"`.

The method signature pulls the argument out of the `Parameters` wrapper, so the body works with a plain `state` string. The method returns `Result<CallToolResult, ErrorData>`.

```rust
async fn get_alerts(
    &self,
    Parameters(MCPAlertRequest { state }): Parameters<MCPAlertRequest>,
) -> Result<CallToolResult, ErrorData> {
    let state = state.to_uppercase();
    let url = format!("{NWS_API_BASE}/alerts/active/area/{state}");
    // ...
}
```

Uppercasing turns `"ca"` into `"CA"`. With `NWS_API_BASE` set to `https://api.weather.gov`, the URL is `https://api.weather.gov/alerts/active/area/CA`.

Next the tool calls `make_nws_request::<AlertsResponse>(&url)`. That generic helper issues a GET with `reqwest`, sets a User-Agent header and `Accept: application/geo+json`, checks the response with `error_for_status()`, and deserializes the JSON body into the requested type.

Each feature in the response becomes an `Alert` with five string fields: `event`, `area`, `severity`, `description` and `instructions`. If California has nothing active, the list is empty, and the tool returns an empty array as its structured content instead of reporting an error.

Finally the text and the list go to `dual_channel_result(text, &alerts)`:

```rust
fn dual_channel_result(
    text: String,
    structured: impl Serialize,
) -> Result<CallToolResult, ErrorData> {
    let value = serde_json::to_value(structured).map_err(|e| {
        ErrorData::internal_error(format!("failed to serialize structured content: {e}"), None)
    })?;
    let mut result = CallToolResult::success(vec![ContentBlock::text(text)]);
    result.structured_content = Some(value);
    Ok(result)
}
```

The helper converts the alerts to a JSON value, builds a successful result around the text, and attaches the value to `structured_content`.